**Questions operators ask midway through a restore**

These answers apply to self-hosted Claude Managed Agents after a backup has been loaded into a second database named `<database>_restored`.

**Do I have to edit my connection strings?**
No. You swap the databases by renaming them, and the restored one takes over the current name so that connection settings keep working.

**Is my current database deleted by the swap?**
It stays on disk as `<database>_upgraded`.

**Can I rename on Kubernetes while pods are still up?**
Stop everything beforehand: the dispatcher that manages sandboxes and the sandbox pods first, the servers second. Otherwise, sessions created since the backup can lose their files before you get to copy them.

**How do I find the server Deployment that I need to scale down?**
Query by label in the `cma-server` namespace:

```bash
server=$(kubectl -n cma-server get deployment -l anthropic.com/role=server -o jsonpath='{.items[*].metadata.name}')
echo "$server"
```

If nothing prints, confirm that `kubectl` is pointed at the correct cluster.

**I removed a vault credential last week, after the backup. Is it gone?**
It is back in the restored database, and the server can use it from the moment it starts. Revoke it at the issuing service. The same holds for the earlier version of a credential that you replaced.

**Will dynamic workflows pick up again?**
For backups taken on 0.20.0 or later, the server resumes every run that was open at backup time, and a resumed run can perform its actions a second time. Use `cma-server sched` to list runs and end those that must not continue, with no server running while you do it.